**`alwaysThinkingEnabled` in Claude Code**

`alwaysThinkingEnabled` is a Boolean Claude Code setting that turns extended thinking off for every session when it is `false`. It is unset by default, so thinking is on for models that support it, and `true` changes nothing. The key can go in any settings file, though most people set it through `/config`.

```json
{
  "alwaysThinkingEnabled": false
}
```

On models that always think, such as Opus 5.5, Sonnet 5.5, Haiku 5.5 and the Fable models, `false` has no effect. On third-party providers Claude Code only omits the `thinking` parameter, so adaptive-reasoning models may still think.